Yusuf builds an internal dashboard that toggles and refreshes Claude Code plugins for his team. His wrapper searches the command output for phrases like "Successfully", and it can't reliably tell one failure from another.

Machine-readable output fits better. `claude plugin enable`, `claude plugin disable`, and `claude plugin update` all accept `--json`, which prints the result as one JSON object on the last line of stdout, in the same format as `claude plugin install --json`:

```bash
claude plugin update formatter@my-marketplace --json | tail -n 1
```

Yusuf parses only the last line, since a marketplace-declared command can be printed ahead of it. Three fields are always present: `command` (the subcommand that ran), `outcome` (`ok` or `failed`), and `message`. Fields such as `pluginId`, `scope`, and `failureCode` appear only when they apply. A usage error, such as an invalid `--scope`, prints no result line and exits `1` with the reason on stderr.